**Q: Our associates live in Excel, and we also need something to drop into the investment committee deck. What does the returns-analysis skill actually hand back?**

You get both. The returns-analysis skill in Anthropic's anthropics/financial-services repository specifies an Excel workbook with four parts: an assumptions tab, the returns calculation, the sensitivity tables formatted with conditional coloring, and a scenario summary. Alongside the workbook, it calls for a one-page returns summary suitable for an IC (investment committee) deck. Keep in mind the repository README's condition that its agents draft analyst work product for review by a qualified professional. Every output is staged for human sign-off, and you are responsible for verifying it.